**Troubleshooting: the Anthropic Connectors Directory FAQ shows no questions in the Claude Help Center**

*Symptom.* You open the Anthropic Connectors Directory FAQ in the Claude Help Center at support.claude.com, perhaps from an old bookmark, and find a short notice where you expected questions and answers.

*Cause.* The Connectors Directory FAQ has moved. It now lives in the Claude developer docs, and the Help Center article at https://support.claude.com/en/articles/11596036-anthropic-connectors-directory-faq only announces the move and links onward.

*Fix.*

1. On the Help Center notice, select the link labeled "View the FAQ" to reach the Connectors Directory FAQ in the Claude developer docs.
2. If you were looking for the Partnership FAQ, select the second link, labeled "Partnership FAQ", which appears beside the first.
3. Replace your bookmark with the developer docs page that you land on, and update any team notes that still send people to the Help Center for these answers.

*If neither FAQ is what you wanted.* The notice also lists five related articles. Two of them concern directories: "Anthropic Software Directory Policy" and "Browse skills, connectors, and plugins in one directory". The other three concern connectors themselves: "Use connectors to extend Claude's capabilities", "Build custom connectors via remote MCP servers" and "When to use desktop and web connectors".